**GitLab token redaction in Claude Code 2.1.232**

Claude Code 2.1.232 added secret redaction for these GitLab token families, identified by prefix:

```
glrt-  gloas-  glptt-  glagent-  glimt-  glsoat-  glcbt-  glft-  glffct-
```

Routable tokens with the `glpat-` and `gldt-` prefixes received full redaction in the same release. The config store of the `glab` CLI, GitLab's command-line tool, also gained the sandbox and credential-path protection that Claude Code already applied to `gh`, the GitHub CLI.